The version ID is what to leave out when you manually delete remaining objects from `slab/` and `media/` in an Enterprise Frontier Safeguards (EFS, beta) Amazon S3 bucket. On Claude Platform, this cleanup prepares the bucket's storage destination for deletion, and it applies only to objects still present a few days after the last data's retention period has ended. Old versions and delete markers count as contents too, so give the lifecycle rules at least 3 days after each delete to clear them.